"List user's opt statuses of phone numbers" is a Zoom Phone endpoint in the SMS Campaign group that stands apart in the Zoom plugin's granular scopes reference (anthropics/knowledge-work-plugins). It is listed with three OAuth scopes: an unsuffixed one plus the `:admin` and `:master` variants. No other SMS Campaign endpoint in that reference has an unsuffixed scope; the rest show only `:admin` and `:master`.

```
phone:read:sms_campaign_number_opt_status
phone:read:sms_campaign_number_opt_status:admin
phone:read:sms_campaign_number_opt_status:master
```